**Q: I only want the sound from our Zoom cloud recordings, no video. My guess is that I should grab the M4A file and ignore the MP4. Correct?**

Correct. The file types reference in the Recording & Transcription guide of the partner-built Zoom plugin for Claude (anthropics/knowledge-work-plugins) describes the M4A file type, with the .m4a extension, as the audio-only recording. The MP4 file type, with the .mp4 extension, is the video recording, in either active speaker or gallery view. A comment in the guide's code notes that the MP4 includes audio too. When the guide's webhook handler loops over `recording_files`, it tells the two apart with `file.file_type`, saving `'M4A'` files as audio and `'MP4'` files as video.